A forecast is read at a glance and re-run often, which is why the "best for skill" preference resolves to an HTML visual artifact, the same format used by default. On that page, stat tiles give the 30-, 60- and 90-day nets with their confidence ranges, a table carries transaction detail, and a header panel names sources and opening balance. Status pills mark projected shortfalls as critical and late-payer or thin-data flags as warn. Claude checks `Output preference` in the `## Business context` block, and markdown is never the default, under the cash-flow-snapshot skill of Anthropic's small-business plugin.